A buy-side analyst covering retail names has just installed the equity-research plugin from Anthropic's GitHub repository anthropics/financial-services and wants a quick way to write down why the fund owns a stock. She looks for a command that does this and wonders what to type after it.

The command is `/thesis`, defined in `plugins/vertical-plugins/equity-research/commands/thesis.md`. A slash command is a short instruction typed with a leading slash, and this one opens with a header that states its purpose and its input:

```yaml
---
description: Create or update an investment thesis
argument-hint: "[company ticker]"
---
```

The description shows that one command covers both a new thesis and a revision. The argument hint shows that the input is a company ticker, so she types `/thesis` followed by the stock's ticker. The repository states that its outputs are drafts for review by a qualified professional and are not investment advice.